To confirm from a terminal that a Zoom Cobrowse app serves its customer page and agent page, and that its config endpoint answers with valid JSON flags, a developer can send three requests:

```bash
curl -sS -i "$COBROWSE_BASE_URL/customer"
curl -sS -i "$COBROWSE_BASE_URL/agent"
curl -sS -i "$COBROWSE_BASE_URL/api/config"
```

They appear as the "Copy/Paste Validation Commands" in the Cobrowse 5-Minute Preflight Runbook, part of the `cobrowse-sdk` skill in the partner-built Zoom plugin.